**My Claude Code `Stop` hook exits 2 so Claude keeps working, and it also prints `continue: false`. Claude ends the turn anyway. I thought exit 2 always wins?**

It doesn't win here. In Claude Code, on events such as `Stop` and `SubagentStop`, JSON output that sets `continue: false` outranks exit code 2, so Claude (or the subagent) finishes its turn even though the hook signaled a block. Remove the `continue` field from the JSON and the exit code will keep Claude or the subagent working.

`PreToolUse` behaves differently. A hook on that event that exits 2 leaves the tool call blocked whether or not `continue: false` appears in its output.